**Getting a 404 when I ask the Compliance API for a remote session's messages. I'm sure I copied the ID correctly. What gives?**

A badly formed identifier would give you 400, not 404, so the format of your `cse_...` ID is unlikely to be the cause. `GET /v1/compliance/apps/sessions/remote/{claude_remote_session_id}/messages` responds with 404 in three situations:

- The session is still `pending`.
- The session has been deleted.
- The session is outside the organizations that your key may read.

Check which of those fits your session. If it is still `pending`, the 404 lasts for as long as it stays in that state. If you ever see 400 instead, look at the session identifier, since that status is what a malformed one produces.